After finishing the setup questions, a legal operations analyst wants to open the saved answers in a text editor and asks where they went. The cold-start-interview skill of Anthropic's privacy-legal plugin (repository anthropics/claude-for-legal) writes the practice profile to this path:

```
~/.claude/plugins/config/claude-for-legal/privacy-legal/CLAUDE.md
```

The skill tells Claude to create any parent directories that are missing, and to take the section layout from the template at `${CLAUDE_PLUGIN_ROOT}/CLAUDE.md`, which serves as the scaffold. The answers are kept in one file so that every other skill in the plugin reads from the same understanding of the team's practice. Once the file is written, the skill has Claude show a summary and offer a first task, so the analyst sees what was recorded before she starts working.